Tom is a licensed attorney preparing for a second state's bar after a move. He doesn't want to restate where he is sitting the exam, what format it uses, or which subjects give him trouble every time he practices.

The `session` skill in the law-student plugin of Anthropic's claude-for-legal repository reads those details from a stored file. Right after parsing the subject and the number of questions, it loads:

```
~/.claude/plugins/config/claude-for-legal/law-student/CLAUDE.md
```

From that file the skill takes three things: the student's jurisdiction, the exam format and the weak subjects. When Tom runs `/law-student:session Evidence 10`, he supplies only the subject and the count, and those three background details come from `CLAUDE.md` before any question is asked.